**Template for a fail-closed `plugin.register` handler?**

*Need the full `register` shape for a Claude Code policy mod. `checkMod` is already written.*

Here is the JavaScript pattern, where `checkMod` is your named check that runs as another mod is about to load:

```javascript
export function register(on) {
  on('plugin.register', checkMod).catch(async ($, e, next) => {
    if (e.tier !== 'user') return next(e)
    if (e.provides && !next.called) return next({ ...e, provides: { ...e.provides, modules: [] } })
    return { refuse: 'Acme policy check failed, so this mod was not loaded' }
  })
}
```

The first line passes on mods outside the `user` tier. The second leaves out the unchecked mod's hooks module, using `e.provides`, which requires Claude Code v2.1.326 or later. The third refuses with a reason in the remaining cases. Keep any other hooks you have, such as audit hooks, inside the same `register` function. This covers a check that throws; don't rely on it for one that exceeds its time limit.